**Choosing a Claude Code hook: every tool call, or only those needing approval?**

If a hook has to inspect all tool calls, including those that run with no permission check from the user, put it on `PreToolUse`. If it should see only the calls where a permission prompt is imminent, plus those that would be auto-denied because no prompt is possible, put it on `PermissionRequest`. One tool escapes both choices: a call to `EndConversation` triggers neither hook event.